**Getting an integer context percentage in Bash for Claude Code's status line**

To print context usage without decimals, or to use it when sizing a progress bar, a Bash status line script for Claude Code needs a whole number that is never null. One pipeline covers both needs. It substitutes 0 for a null value with jq's `// 0`, then drops any fraction with `cut -d. -f1`. The field being read from the stdin JSON is `context_window.used_percentage`.

```bash
#!/bin/bash
input=$(cat)
PCT=$(echo "$input" | jq -r '.context_window.used_percentage // 0' | cut -d. -f1)
echo "$PCT%"
```